Results that can no longer be downloaded may simply be too old. A useful check is whether 29 days have gone by since the batch was created, because the count runs from `created_at` and ignores the later `ended_at` time. The same upper limit governs the submitted prompts, since request data and response data are stored together for up to 29 days. This retention rule belongs to Claude's Message Batches API, the interface for processing Messages requests asynchronously in bulk.